**Does it matter who owns a plugin when I want members to stop getting it? I'm using the Claude Enterprise Plugins API.**

Ownership decides your options.

An organization-owned plugin can be withheld reversibly through its installation settings, which control who can use it. Deleting it is also possible in a `manual` marketplace, but that is permanent and removes its installation settings along with it.

A member-owned plugin has no reversible path in this API. The only way to withhold it is `DELETE /v1/organizations/plugins/{plugin_id}`, and that works only when its marketplace is `manual` rather than synchronized from Git. The delete succeeds even if the member has left the organization. It withdraws the plugin's shares and makes the plugin disappear for its owner too, and it cannot be undone.